**Finding the OAuth scope for a Zoom API endpoint**

To learn which granular OAuth scope goes with a given Zoom API endpoint, a developer can read the scope as product:action:resource, with an optional `:admin` or `:master` ending. In `phone:read:voicemail:admin`, for example, the product is `phone`, the action is `read`, the resource is `voicemail` and the suffix is `:admin`; the variants `phone:read:voicemail` and `phone:read:voicemail:master` follow the same layout. The endpoint-by-endpoint mapping lives in `partner-built/zoom-plugin/skills/oauth/references/granular-scopes.md`, part of the partner-built Zoom plugin for Claude in the anthropics/knowledge-work-plugins repository on GitHub.